Message threads, a public beta feature of the Claude API, treat the first request differently from the ones that follow. The first request includes the full conversation, and it starts the thread. Every request after that carries two things: the new messages and the ID of the previous response. Anthropic described this request pattern in its changelog on November 2, 2026.